**Publish a support contact before customers start paying**

Customers whose Claude organization is charged for usage in your app will bring their questions to you, including questions about those charges. From Anthropic they get the Linked platforms page and the approval page in their Claude Console, and nothing more for your app, so they need to know where to find you. This division of work is part of Linked billing (Claude Platform OAuth, beta). Creating your app is also when you agree to the Linked Billing Beta Terms.